Four endpoints of the Claude Enterprise Analytics API are legacy: `usage_report`, `cost_report`, `user_usage_report`, and `user_cost_report`, all under `/v1/organizations/analytics/`. They serve cost and usage reports and remain supported. New integrations should use the Usage and Cost Analytics API in their place. The legacy status is limited to these four; the other Claude Enterprise Analytics API endpoints are not legacy.